**We're approved for managed services under Anthropic's Cyber Defender Program. A client gave us a verbal go-ahead, so can we start now and do the paperwork later?**

No. The Anthropic Cyber Defender Program Requirements (version 1.0, effective November 16, 2026) require a Managed Service to verify the identity and legitimacy of each approved End Customer and to hold written client authorization for the in-scope systems before any engagement begins.

Each engagement must also document the Approved End Customer, the authorized scope and the dates, and that record must be available to Anthropic on request. Model use outside a registered engagement is treated as out-of-scope traffic. So is model use for explicit internal security efforts. You must implement and maintain these controls at all times.